Code that saves whatever token comes back after approval and later sends it as the customer's credential has a flaw in one Linked billing case. Linked billing is the beta Claude Platform feature where customers pay for your product's Claude usage through their own Claude organization. Check which scope the customer approved first. If it was solely the deprecated `org:billing_attribution`, the code exchange does hand back an `access_token`, yet that value isn't the customer's own access token. Don't treat it as one.